A team building a language-learning product runs all of its Jest tests in the `"jsdom"` environment, because most of them exercise web components. They have now written a module that asks Claude for practice sentences through the Anthropic TypeScript SDK (`@anthropic-ai/sdk`). They want to test it in the same suite and then reuse it inside their React Native phone app.

Both plans meet a support limit. The SDK supports Jest 28 or greater with the `"node"` environment, and `"jsdom"` is not supported at this time. The tests for the Claude module should run under `"node"` on Jest 28 or newer.

React Native is also not supported at this time. The module can instead live on a supported runtime, such as a server on Node.js 20 LTS or later (a non-EOL version), which the phone app then calls.